Kenji administers Claude Enterprise for a marketing agency. A company-owned Plugin for campaign reports is misbehaving, and he wants it out of people's hands until a fix lands, with the option of bringing it back afterwards.

Calling the Plugins API's Delete Plugin endpoint, `DELETE /v1/organizations/plugins/{plugin_id}`, would be the wrong move, since it permanently destroys the Plugin and every version. The reversible route for an organization-owned Plugin is to set its organization-wide installation setting to `not_available`.

One more step matters. Group settings override the organization-wide setting for the members of that group. If the analytics team has its own group setting for this Plugin, that setting still governs those members after Kenji changes the organization-wide one. He has to remove or change every such group setting as well for the Plugin to be out of use across the agency.